An alarm fires at a vending-machine operator: a restocking analysis limited to $8.00 finished at $8.27. The alarm treats any cent over the limit as a failure.

Some overshoot is expected with a Claude Managed Agents session budget. Enforcement is a gate that runs before every model request: the platform checks whether consumed list cost (usage priced at public list rates) has reached the cap and pauses the thread if it has. The request that crosses the cap is allowed to complete, so the final figure can exceed the cap by at most one model request per running thread.

With async tools the gap can be wider, because scripts and calls still open at the cap can continue and push the cost further past it. The budget bounds new work and is not an exact stop, so the alarm needs a margin above `"800"` cents.